A procurement lead at an online furniture shop is signing an analytics vendor that will also use the shop's customer data for its own purposes. The shop's policy tells customers, "we don't sell or share data with third parties," and she wants to know whether the deal breaks that promise.

The use-case-triage skill in Anthropic's privacy-legal plugin (claude-for-legal GitHub repository) lists this exact pattern as a common privacy policy conflict. When data passes to a vendor for the vendor's own purposes, the skill tells Claude to research whether the flow falls within a regulated "sale," "share," or other disclosure category. That research is done under each applicable regime, one by one.

Her counsel starts the check with `/privacy-legal:use-case-triage` and a description of the vendor relationship. If the flow directly conflicts with the policy, the classification is STOP until the policy or the activity changes.